**Q: How do I choose the tier new hires get when they join our Claude for government organization? Anything risky about changing it later?**

Go to **People > Tiers** in the organization admin portal, open the seat tier, select **New members start here**, and click **Save**. People then start on that tier when they join. This works for self-managed tiers, which your organization creates, and for Anthropic-managed tiers, which Anthropic sets up when your agency buys seats.

Only one tier holds the setting: turning it on for one turns it off for any other. Be careful when turning it off on a tier that has a seat limit and a mapped group, because doing so can move provisioned users who are in no mapped group to another tier.